"We've been customers for years, so surely we're grandfathered in," says the lead of a restaurant-reservations bot on Claude Opus 5.5. The bot edits past messages whenever a party size changes, and she wants to skip the cleanup ticket.

The ticket should stay. The Claude API's history-editing check returns a 400 reading "Invalid `signature` in `thinking` block. The block is bound to a different conversation." when the system prompt, tool list or an earlier message changed after a thinking block was produced. An account's age doesn't rule this error out. On Claude Opus 5.5 it is possible with `prefix_mismatch_behavior` unset and certain with `"error"`.

The work is also identical on old and new accounts. The team recovers by stripping the affected thinking blocks or by sending `"drop_block"` under the beta `thinking-binding-controls-2026-08-01`, then changes the bot so that it stops editing history.